**We raised effort on Claude Opus 5.5. Does prompt caching matter more or less now?**

More, going by Anthropic's measurements on a 478-problem SWE-bench Pro coding subset. Anthropic re-priced recorded token counts to get a caching factor: the token cost with every input token charged at the input price and output tokens unchanged, divided by the cost as a customer is metered. A task's first request is priced as a cache write. For Claude Opus 5.5, the factor climbed with effort:

| Effort | Caching factor |
| --- | --- |
| `low` | 2.4 |
| `medium` (default) | 3.3 |
| `high` | 3.8 |
| `xhigh` | 5.4 |

The `xhigh` figure rests on one run. At `high`, for example, the same tokens would have cost 3.8 times as much without caching.